Streamed JSON from Claude Sonnet 5 arrives in smaller pieces than it would from a model later than Claude 5.5, so guidance written for later models is a poor basis for expectations. Anyone using structured outputs in the Claude API on Claude 5.5 or earlier, or on Claude Mythos Preview, should treat two items as being about later models only. One is the remark on citations with web search found in "Structured outputs". The other is the whole of "Streaming structured outputs".